AWS CloudTrail holds a record of which job an Anthropic session declared when it used the review role on a customer's S3 bucket for Claude Platform's Enterprise Frontier Safeguards (EFS). A session may be labeled `anthropic-efs-review-removal`, the only label that can delete, or `anthropic-efs-review-cases`, for example. Anthropic sets the label on assuming the role, and the value that CloudTrail captures is the session's STS source identity.